A long agent loop has prompt caching switched on for its advisor model, yet every consultation misses the cache. The guidance is as good as before, and only the bill has grown. With the Claude API's advisor tool (beta), where a faster executor model asks a stronger model for a plan, this pattern can come from context editing. Clearing thinking turns moves the transcript quoted to the advisor each turn, so the cached prefix no longer matches. The setting responsible is `clear_thinking` with any `keep` other than `"all"`, and the fix is `keep: "all"`.